Visitors are arriving at an online language school's website, but the site's editor notices two problems. Many leave the landing page almost at once, and those who stay rarely finish the enrollment form. In the performance-report skill of Anthropic's Marketing plugin, these belong to separate funnel stages. A high bounce rate or low time on page signals trouble at the Consideration stage, which is addressed through landing page content, page speed, content relevance and UX (user experience). A low conversion rate signals trouble at the Conversion stage, which is addressed through the offer, the CTA (call to action), form length, trust signals and page layout. The editor would work on content and speed for the quick exits, and on the offer, form and layout for the unfinished enrollments.